A contractor hired by a real-estate brokerage is scoping a tool that adjusts how Claude behaves in the agents' Slack channels. Her kickoff email needs to list what the client must provide. The feature is the Claude Tag API, and it has two requirements to confirm early. It is available only to Claude Enterprise organizations, and the Python calls need an Enterprise Admin API key in the `ANTHROPIC_API_KEY` variable. It is also a beta, with the header `experimental-claude-tag-2026-10-21`.

Once the key is in place, she creates the client without arguments and can try a lookup using Slack's own workspace and channel IDs:

```python
client = anthropic.Anthropic()

page = client.beta.organization.claude_tag.slack_channels.list(
    slack_workspace_id="T01ABCD2EFG",
    slack_channel_id="C05HJKL6MNP",
)
```

If the brokerage isn't a Claude Enterprise organization, this API isn't an option for the project.